Anthropic's guide on deploying Claude across an organization separates conversational AI tools from agents. A conversational tool takes a question and returns its output inside a chat window. With an agent, the user describes an outcome, and the AI plans the steps, executes them and delivers something tangible across the user's files and tools. According to the guide, coding agents paved the way for this pattern, and functions beyond software engineering are now transforming their work by building specialized agents.